Trajectory monitoring, as Cognition CEO Scott Wu described it to Anthropic, means detecting when an autonomous agent is going off track and steering it back. Wu said a lot of Cognition's engineering work on its AI software engineer Devin goes into it, because the agent has to stay focused over long horizons without drifting. He added that before today's frontier models the primary failure mode was consistency: output quality degraded over long contexts, variance was high, and agents weren't reliable enough to trust autonomously.